After a weekend server move, Fatima, who looks after operations for a tutoring start-up, finds that the session bot now stops with error 1002. A colleague's test copy reports 1003, and she wants to know whether the two are the same problem.

Both numbers fall in the 1000+ range, which the Zoom Video SDK for Linux uses for authentication errors in its `ZoomVideoSDKErrors` enum. The API reference in the Zoom plugin (Anthropic's `knowledge-work-plugins` repository) lists five:

```cpp
// Auth errors (1000+)
ZoomVideoSDKErrors_Auth_Error = 1001,
ZoomVideoSDKErrors_Auth_Empty_Key_or_Secret = 1002,
ZoomVideoSDKErrors_Auth_Wrong_Key_or_Secret = 1003,
ZoomVideoSDKErrors_Auth_DoesNot_Support_SDK = 1004,
ZoomVideoSDKErrors_Auth_Disable_SDK = 1005,
```

The codes are different. Fatima's 1002 is `Auth_Empty_Key_or_Secret`, whose name points to an empty key or secret. Her colleague's 1003 is `Auth_Wrong_Key_or_Secret`, which names a wrong one. The group also holds `Auth_Error` at 1001, `Auth_DoesNot_Support_SDK` at 1004 and `Auth_Disable_SDK` at 1005.